**Where the user profile ID travels in a request**

A business that serves end customers through Claude, whether as a platform, a gateway or a reseller of API access, can register each customer as a user profile and receive an ID beginning with `uprof_`. The benefit is containment: a safety enforcement action can be applied to the one customer concerned instead of the entire organization.

Registering a profile doesn't attribute anything by itself. The ID has to accompany each request made for that customer, and a request that carries no profile is attributed to nobody. The carrier depends on how the request is sent.

| How you call Claude | Where the ID goes |
| --- | --- |
| Raw HTTP to the Claude API | `anthropic-user-profile-id` header |
| SDKs and the CLI | `user_profile_id` argument, in each SDK's casing |
| Amazon Bedrock | Top-level `user_profile_id` field in the body |

In the Python SDK, with `profile_id` holding the stored ID:

```python
message = client.messages.create(
    model="claude-opus-5-6",
    max_tokens=16000,
    messages=[{"role": "user", "content": "Hello"}],
    user_profile_id=profile_id,
)
```

Bedrock needs extra care. The body field replaces the header there, and only some Bedrock models and endpoints take it. Sending it to the others can produce a 400 error, so add the field conditionally. Bedrock also lacks the profile endpoints. Create profiles in a Claude API organization, or one on Claude Platform on AWS, and link your AWS account to that organization first. A successful Bedrock response doesn't confirm that the ID matches a profile.